**Which organizations can remove group members by API**

Only a Claude Enterprise organization can remove a User from an RBAC Group with a Claude API call. The limit comes from the RBAC Groups API as a whole, which is not offered to any other kind of organization. The call in question is the beta endpoint Remove RBAC Group Member, a `DELETE` on `/v1/organizations/rbac_groups/{rbac_group_id}/members/{user_id}`. Even within Claude Enterprise, that call cannot change groups that an identity provider provisioned (source type `"scim"`).